**How many turns will a browsing task take?**

The count depends on what each round of results shows. Asked how to get started with a product, `claude-opus-5-6` might see a "Getting started" link in an accessibility tree and request a click on it, then read that page and write its answer. With the browser use tool (`browser_toolset_20260801`) on the Claude API, this choice between more member calls and a text reply follows each set of returned results: page text, accessibility trees, screenshots and tab state.